# How to find out how many billed output tokens went to thinking in the Messages API

A developer calling Anthropic's Messages API can separate thinking tokens, meaning the output tokens that went to thinking, from the rest of the billed output. Anthropic announced this reporting for API accounts in the claude.com changelog entry "See how many output tokens went to thinking," which said responses now break thinking tokens out of billed output tokens.

**1. Read the field.** Look up `usage.output_tokens_details.thinking_tokens` in the Messages API response. It reports how many of the output tokens you were billed for were thinking tokens.

**2. If you stream, wait for the last `message_delta`.** A streamed response delivers the breakdown only on the final `message_delta` event. Code that looks for it on any other event will not find it.

**3. Compare the count with the billed output.** Take a hypothetical response billed for 1,000 output tokens in which `usage.output_tokens_details.thinking_tokens` is 600. In that case 600 of the 1,000 billed tokens were thinking tokens, or 60 percent, and the other 400 were not. The 600 are included in the 1,000.

**4. Tune from real traffic.** According to Anthropic's changelog, the field lets you see what thinking costs on real traffic and tune your budget from that. Reading the value on the responses your application actually receives gives you the figures for that adjustment.